**Paying for a strong model only at decision points in Claude Code**

Running the strongest model on every turn is usually more expensive than letting a faster model do the work and bringing in a stronger one only when a decision calls for it. Claude Code supports that arrangement, for instance with Sonnet as the main model and Opus giving guidance, and the stronger model's consumption is added to the session totals reported by `/usage`. The feature that provides it is the advisor tool, now deprecated and due to turn off in January 2027.